Tomás runs Claude Code on a second monitor and has a hook, a piece of custom logic tied to a Claude Code event, that plays a chime on notifications. It rings for everything, and he has started ignoring it. Separately, a hook in his SDK-driven automation does slow work, and he wants to decide how long it may run.

Two November 2025 releases of Claude Code cover these needs. Version 2.0.37 (November 11, 2025) added matcher values for Notification hook events, so Tomás can give his chime hook a matcher and narrow the notifications it responds to. Version 2.0.41 (November 14, 2025) added SDK support for custom timeouts for hooks, so in his SDK code he can set a timeout of his own for the slow hook. The timeout change was listed for the SDK specifically, and it requires 2.0.41 or later.